**`seedream-v4.5` as the alternative to Nano Banana 2**

`seedream-v4.5` is the model that the QuickDesign skill, in the `quickdesign` plugin of anthropics/claude-plugins-community, names as the alternative to its default image-edit model, Nano Banana 2 (Gemini 2.5 Flash Image). The switch has two conditions, and both must hold: the user is on a tight budget, and the edit is a simple identity-pin with no need for fine-print or brand-text fidelity. According to the skill, Nano Banana handles brand text better but costs slightly more.